**Q: I've shipped plenty of chat agents, and now I'm building one that runs in the background. Which part deserves the most caution?**

Permissions. Anthropic's "Building always-on agents" guide says this is where always-on agents carry the most risk, because a run (one period of the agent's work) holds the user's access and, by design, operates unattended. For each tool call, the agent needs to decide whether to proceed on its own, block the call, or wait for approval.

The components are the same three that other agents use. A credential store keeps secrets behind a proxy, auto mode uses classifiers to review higher-risk actions, and deferred tool calls pause an action until the user responds.